**Q: Filling in the deployment config for a Python service that reaches the Claude API through Okta. Which environment variables do I set?**

The Python example for Okta Workload Identity Federation (WIF) reads five. Four use `os.environ[...]`: `OKTA_ISSUER`, `ANTHROPIC_FEDERATION_RULE_ID`, `ANTHROPIC_ORGANIZATION_ID` and `ANTHROPIC_SERVICE_ACCOUNT_ID`. The fifth, `ANTHROPIC_WORKSPACE_ID`, is read with `os.environ.get(...)`. `OKTA_ISSUER` is your custom authorization server's issuer URL, and the token function `fetch_okta_token` posts to `f"{os.environ['OKTA_ISSUER']}/v1/token"`. The rest go to the credentials object:

```python
WorkloadIdentityCredentials(
    identity_token_provider=fetch_okta_token,
    federation_rule_id=os.environ["ANTHROPIC_FEDERATION_RULE_ID"],
    organization_id=os.environ["ANTHROPIC_ORGANIZATION_ID"],
    service_account_id=os.environ["ANTHROPIC_SERVICE_ACCOUNT_ID"],
    workspace_id=os.environ.get("ANTHROPIC_WORKSPACE_ID"),
)
```